After his first full test run, Kwame stares at one number and asks his teammate whether it is good. He is a junior developer tuning a prompt that has Claude generate code, and his prompt evaluation produces a combined score from a model grader, which judges task following, and a code grader, which checks format and syntax.

The combined score reflects both the semantic quality and the technical correctness of the generated code, but a single score in isolation says little. Its value comes from comparison across prompt iterations. Kwame should record this first result as his baseline, change the prompt, run the evaluation again, and set the new score against the old one. The comparison shows whether the change actually led to better, more reliable code generation, and he can repeat it for each later revision of the prompt.